**Replit and Claude: a sequence of events**

The stages below follow Anthropic's customer case study of Replit, a platform whose AI agent builds applications from natural-language descriptions.

**2024: the model choice.** Replit settled on Claude as the underlying model for its agent. Michele Catasta, Replit's President and Head of AI, tied the decision to one release: "We made the choice back when Sonnet 3.5 came out, and since then Anthropic has had the best coding models on the market." That ranking is Catasta's own claim.

**Subsequent model generations.** Replit stayed with Claude across multiple generations of Anthropic models, and the pace of those releases shaped its product cadence. Each new release became the foundation for a new version of the agent, often shipped on the same day. Catasta said that getting early research previews "feels like receiving a shiny toy at Christmas," and called the discovery of what a model can do the most exciting window of time before the grind of launching the next agent version.

**Agent 4.** The version described in the case study concentrates on design, creative flow and reducing context switching. It runs on Google Cloud's Agent Platform and splits its work between two models. Claude Sonnet 4.6 carries the sustained development work, while Claude Opus 4.7 takes sophisticated architectural decisions and complex multi-file refactoring.

**Revenue as the platform scaled.** The case study reports that Replit's annual recurring revenue rose from $1M to $240M as its AI-native platform scaled with Claude.